**Claude writes our changelog entries, and I want them to match our house voice and layout. Which technique gives the best odds?**

Show it finished entries. Putting a few well-crafted examples in the prompt is called few-shot or multishot prompting, and it ranks among the most reliable ways to steer Claude's output format, tone and structure. It improves accuracy and consistency as well.

For quantity, aim for 3–5 examples, the range that gives the best results. In your case that means picking three to five changelog entries that represent the voice and layout you want, and including them with your instructions. The advice applies to current Claude models, including Claude 4.6 and later and Claude Haiku 4.5.